**Looking up one federation rule by ID**

An administrator who knows the ID of a workload identity federation rule (`fdrl_...`) and wants to read that single rule sends a GET request with the ID as the last path segment:

```
GET /v1/organizations/federation_rules/{federation_rule_id}
```

The result is a `FederationRule` object describing how an external OIDC identity is bound to Anthropic. The request works only with an `org:admin`-scoped OAuth access token, and an Admin API key is refused. In the Claude API this operation is named Get Federation Rule.